A product manager at a small industrial software firm is estimating a schedule and wants a real team's sense of how much time hosted agent infrastructure saves. One estimate comes from Adam Hnaien, who built ARIA (Adaptive Runtime Intelligence) with Idriss Benguezzou. ARIA is a factory-maintenance system from Anthropic's Built with Opus 4.7 hackathon, and it ran on Claude Managed Agents.

Hnaien called the use of Managed Agents "the difference between shipping ARIA in five days and shipping ARIA in five weeks." His reasoning was that Anthropic already hosts the sandboxed Python environment, secure execution, session persistence and MCP dispatching, so the pair spent their week on the product itself. The five-days-versus-five-weeks comparison is his own description of one hackathon project.